Thirty tickets all need to move into next week's sprint, and the scrum master handling them would rather make one change than thirty. Canopy, the JIRA-like app specified in `prompts/canopy/BUILD_PLAN.md` of Anthropic's archived `riv2025-long-horizon-coding-agent-demo` repository, defines a request shape for this. It is the Zod schema `BulkUpdateIssuesSchema` in `shared/src/schemas/issue.ts`:

```typescript
export const BulkUpdateIssuesSchema = z.object({
  issueIds: z.array(z.string().uuid()).min(1),
  update: UpdateIssueSchema,
});
```

`issueIds` is an array of UUIDs that must contain at least one entry, so an empty list is invalid, and a readable key like "CAN-123" does not fit. The `update` object is validated by `UpdateIssueSchema`, the schema for editing an issue, in which fields such as `sprintId`, `priority` and `status` are optional. The scrum master's request would list the thirty IDs and set `sprintId` in `update`.